**My one Managed Agents environment has turned into a pile of plotting libraries mixed with frontend tooling. Am I limited to a single one?**

No. An environment in Claude Managed Agents (beta) is a reusable configuration template for spinning up containers in Anthropic's infrastructure, and you can create different ones for different use cases. In your situation, that could mean one environment with a package set for data visualization and a second with a package set for web development. Each session requires an `environment_id`, so you choose the matching template when you create the session.

If either environment uses `limited` (deny-by-default) networking, set `allow_package_managers: true` on it. `packages` requires that flag under `limited` networking, and the request fails with a 400 otherwise.